An agency runs chatbots for 60 clients, each with its own API key. A curl script asks for spending per key and gets back only 20 entries.

Twenty is the default page size. In Claude Platform's Usage and Cost Analytics API (beta), `limit` counts rows, with a default of 20 and a maximum of 1,000. The agency can raise `limit` to fit all 60 keys, and the script should still handle paging: while the response's `has_more` is true, repeat the request with the same parameters plus `page=<next_page>`, using the `next_page` value just returned.

One detail affects any check on page length. On `GET /v1/organizations/analytics/cost`, splitting by `cost_type` or `token_type` adds extra rows, and those don't count toward `limit`. A page split this way can hold more rows than `limit`, so the script should rely on `has_more` to decide whether to continue.